**Q: Claude usage is counted in tokens, so why not make tokens as big as possible? Or keep it simple with one per letter?**

Either extreme has a cost. A token is a chunk of text with a numerical ID, and the sentence "The tokenizer rocks." shows the trade-off under three different tokenizers:

- **One token per character:** 20 tokens, which is slow and expensive to process.
- **One token per word:** only 4 tokens, but the model must learn a huge vocabulary (the set of token IDs the tokenizer can produce) to know niche words like "tokenizer."
- **One token per word or subword:** 5 tokens, without needing as many specialized words in the vocabulary.

The third split looks like this:

```
[The] [ token] [izer] [ rocks] [.]
```

Most public tokenizers aim for that middle option.